**Self-Test: Anthropic's Security Practices for Claude Free, Pro and Max**

These questions concern the measures that protect data on Anthropic's consumer products, such as Claude Free, Pro and Max, along with Claude Code used from those accounts. Try each one before reading the answer.

**1. Who at Anthropic receives security and privacy training, and how often?**
All employees receive it, and the training is annual. Anthropic counts this as an organizational security measure.

**2. Name three more organizational security measures.**
Regular security assessments, comprehensive system inventory management, and secure company device management policies all belong to that group.

**3. Which system security measure deals with malicious software?**
Anthropic maintains up-to-date anti-malware protection.

**4. Which system security measure concerns the structure of the network?**
The measure is network segmentation, the practice of dividing a network into separate parts.

**5. How does Anthropic watch for weaknesses at the system level?**
It carries out regular security monitoring and vulnerability checks.

**6. A friend on Claude Max says that a control must be absent because it is not among the measures Anthropic names. Is that reasoning sound?**
It is not. Anthropic describes a variety of industry-standard security measures, divided into system security and organizational security, and states that its measures are not limited to the ones named. Absence from the list shows neither that a control exists nor that it is missing.

**7. In which states is a consumer user's data encrypted?**
Encryption is automatic in two states: in transit and at rest, the latter meaning while the data is stored.